**Our validator rejects any Claude thinking block that has no text, on the theory that it's corrupt. A teammate says that's wrong. Who's right?**

Your teammate is. On the Claude API, the `thinking` field may be an empty string whichever `display` value you choose (`display` is the setting that controls what thinking text comes back). What makes the block valid is its `signature`, the field that holds the encrypted full thinking. A block like this one is fine:

```json
{"type":"thinking","thinking":"","signature":"EqQBCgIYAhIM1gbcDa9GJwZA2b..."}
```

Change the validator so that empty text passes when a signature is present. Blank text isn't limited to `display: "omitted"`, so don't make the check depend on that setting either.